A custom connector is how claude.ai connects directly to a Model Context Protocol (MCP) server that is already reachable from the internet. With that kind of server, no MCP tunnel is involved. Tunnels, which are available in Claude Enterprise, give Claude a path to an MCP server inside a private network, for cases where the server can't have a public endpoint or inbound traffic from Anthropic's IP addresses can't be allowed.